**Where Cowork is available**

Cowork is a workspace in Claude. It is available in the Claude Desktop app, and it can also be used on web and mobile by means of remote sessions. The web and mobile route comes with a condition: a user should check whether remote sessions are available for their plan. Finance work such as reconciling a bank statement against a chart of accounts is one kind of task that runs in Cowork.